**"Learn to work agentically" in AI Fluency for Scientists**

"Learn to work agentically" is a section of the Claude Academy course AI Fluency for Scientists (beta). It explains that in a chat the user directs every step, so the AI saves time only while the user is there. Working agentically means handing over a whole workflow and knowing whether the result can be trusted. Learners finish with a tested skill that does part of their work the way they would, and an agent that reports on their field every week.